In the surveillance-alert workflow set out in Anthropic's guide "The AI investment firm", Claude handles the preparation and a person makes the decision. Claude reads each trade or message that the firm's surveillance system has flagged, rates how likely it is to be a real problem, and drafts a recommendation to close or escalate it, giving the reasons. The compliance officer then makes the call from that write-up.